Priya leads a small mobile team, and her Claude Code plugin has grown to include a checking script, a reviewer agent, a style skill and a report template. Her developers currently run each piece by hand, one after another, and often skip one. She wants a single thing to type that pulls them all together.

Anthropic's plugin-dev plugin addresses this in its command-development skill. The file plugin-features-reference.md, in the anthropics/claude-plugins-official repository, describes multi-component plugin commands: commands that coordinate several plugin components at once. The reference says to use them for "Complex workflows leveraging multiple plugin capabilities".

To build one, Priya writes a single command file whose prompt lists each step and names the component responsible for it, whether script, agent, skill or template. The reference's example, a code review workflow, ends with the instruction "Generate final report combining all outputs."